**Field notes: comparing a garden photo with a seed catalog from Rust**

A small gardening app sends Claude a picture of a plant, a reference picture and a catalog in one request, using the Anthropic Rust SDK (currently in beta) to reach the Claude API.

**Where each input lives.** The SDK creates images and documents from four kinds of origin: raw bytes, a URL, base64 data or a file uploaded earlier. In this app the gardener's PNG sits on local disk, the reference photo is hosted on the web, a tiny label image arrives already base64-encoded, and the catalog was uploaded and has a file ID.

**Assembling the message.** `MessageParam::user` accepts an array of content blocks, the individual pieces of a message:

```rust
let leaf = tokio::fs::read("leaf.png").await?;
let question = MessageParam::user([
    ImageBlockParam::from_bytes(leaf, Base64ImageSourceMediaType::Png).into(),
    ImageBlockParam::from_url("https://example.com/photo.jpg").into(),
    ImageBlockParam::from_base64("iVBORw0KGgo=", Base64ImageSourceMediaType::Png).into(),
    DocumentBlockParam::from_file_id("file_abc123").into(),
    ContentBlockParam::text("How do these compare?"),
]);
```

The local file is read with `tokio::fs::read` and handed to `from_bytes` along with its media type. All three images and the document finish with `.into()`. The closing text block, made by `ContentBlockParam::text`, needs no such call.

**Reading the answer.** After `client.messages().create(params).await?` returns a `message`, the app displays `message.text()`, the reply's text. A debug screen lists the blocks in `message.content` individually, with a fallback arm for block types it does not display:

```rust
for block in &message.content {
    match block {
        ContentBlock::Thinking(block) => println!("Thinking: {}", block.thinking),
        ContentBlock::Text(block) => println!("{}", block.text),
        _ => {}
    }
}
```